A parcel-locker company has a Go notification service and a Java support backend, and both hand-roll code that reads AWS keys before calling Claude Opus 4.6 on Amazon Bedrock. Neither needs it: the Anthropic SDKs for Go and Java can build a Bedrock client from the default AWS credential provider chain.

In Go, with the SDK's `bedrock` package imported:

```go
client := anthropic.NewClient(
	bedrock.WithLoadDefaultConfig(context.Background()),
)
```

In Java:

```java
AnthropicClient client = AnthropicOkHttpClient.builder()
    .backend(BedrockBackend.fromEnv())
    .build();
```

Either client then reaches the global endpoint, which routes dynamically for maximum availability, when given the model ID `global.anthropic.claude-opus-4-6-v1`. Go sets it as `Model` in `anthropic.MessageNewParams`, and Java passes it to `.model(...)` on `MessageCreateParams.builder()`.

Pin both SDKs to the last major version before API version `2026-10-21`. Models numbered 4.6 or lower don't support that version on Bedrock and can return a 400 error.